**`end_turn` doesn't prove the task was completed**

`end_turn` is reported in `stop_reason.type` on a `session.status_idle` event of Claude Managed Agents (beta) in two circumstances: the agent finished its turn, or you interrupted it. Since both share the value, reading `end_turn` alone won't tell a client which of the two happened. In either case the agent has stopped and is waiting for input, and a `user.message` gives it more work when you have some.